Someone waiting for two seats together in a row, a particular seat, a given fare or a hotel stay can set an alert from Claude and let the checking continue without them. The same goes for looser plans: a bucket list names a route or a place, allows flexible dates, and records the price the traveler is willing to pay. The plugin that runs these ongoing checks is SlickTrip, from the Claude marketplace.